# Review of a Claude Tag pilot plan

**Plan as submitted:** "Pilot Claude Tag, the Claude app for Slack, in `#support-tools`, in `#all-regions` (shared across workspaces in our Enterprise Grid), and in the leads' group DM. Turn Claude off at the top level, enable those three, and Claude will be unreachable everywhere else."

**Reviewer comments**

1. *Confirm the method is available.* Open **Claude's access > Channels > Slack**. The **General** tab must show **Respond in all channels**. An organization that sees **Respond in channels** has a single on-or-off switch with no per-workspace or per-channel switches, so it can't enable selected channels. It would use blocked channel patterns, name-based rules, to keep Claude out of particular channels.

2. *A step is missing.* The sequence is to turn off **Respond in all channels**, reset any workspace or channel whose own setting overrides it, and then turn on **Enable Claude Tag in this channel** at the top of each chosen channel's **General** tab. The plan skips the reset.

3. *Drop `#all-regions`.* A channel shared across workspaces in an Enterprise Grid draws its settings from the **Slack** page alone, which rules it out as a chosen channel.

4. *Drop the group DM.* It can't be a chosen channel. Group DMs fall under the **Enable Claude Tag** switch, and Claude won't answer in them while the switch covering their workspace is off.

5. *"Unreachable everywhere else" is wrong.* Members who have connected a Claude account can still use one-to-one DMs. Closing those takes turning off **Allow direct messages**, and a separate control stops DMs from members without a connected account.

6. *Check `#support-tools` for guests or outside sharing.* Guest channels and shared channels need more than the channel switch.